On a family-history site, a lead agent assigns each branch of a family tree to a helper agent. After the twenty-fifth branch it can't start another helper, although most of the earlier ones have finished and are doing nothing.

The session has probably hit `limits.max_live_subagent_threads` (`CMA_LIMITS__MAX_LIVE_SUBAGENT_THREADS`) on its self-hosted Claude Managed Agents server. The setting caps the subagent threads that one session holds at once, at `25` by default. A thread counts until it's archived or terminated, so the idle helpers still take up places.

There are two remedies. Finished threads can be archived or terminated, or the limit can be raised in the server's settings file to any value from `1` to `4000`. Agents that belong to dynamic workflow runs aren't part of the problem, because they don't count toward this limit.